**Lint rules for a request builder that targets Claude Fable 5.1 and Claude Fable 5.2**

A shared library that assembles Claude API requests can catch unsupported settings before they leave the process. These rules apply to `claude-fable-5-1` and `claude-fable-5-2`.

*Rule 1: reject prefill and sampling parameters.* Neither model accepts them.

*Rule 2: reject any attempt to turn thinking off.* Thinking is always on for both, and effort defaults to `high`.

*Rule 3: reject forced tool use.* Setting `tool_choice` to `any` or `tool` returns a 400. Older call sites often trip this rule, because it is one of three breaking changes that Claude Fable 5.1 introduced over Claude Fable 5 and Claude Mythos 5. The other two concern thinking blocks: they became bound to the model that produced them, and editing earlier turns invalidates them ("preserved thinking").

*Rule 4: check sizes.* Both models have a 1M context, 128K max output, a 512-token cache minimum and Claude Fable 5's tokenizer.

*Rule 5, Claude Fable 5.2 only: check tools.* The computer use tool `computer_20251124` gets a 400 everywhere but Amazon Bedrock; use `computer_toolset_20260801`. When Claude Fable 5.2 is the executor with the advisor tool, just two advisors are valid:

```python
FABLE_5_2_ADVISORS = {"claude-fable-5-2", "claude-mythos-5-2"}

def advisor_allowed(executor: str, advisor: str) -> bool:
    if executor == "claude-fable-5-2":
        return advisor in FABLE_5_2_ADVISORS
    raise NotImplementedError("rule covers Claude Fable 5.2 executors only")
```

*Rule 6: require a refusal branch in the caller.* Claude Fable 5, 5.1 and 5.2 can end a response with `stop_reason: "refusal"`, as can Claude Mythos 5.1, whose safeguards vary with the access program. Call sites written for Claude Mythos 5 may lack the branch, because that model ran no safety classifiers and never returns this stop reason.